The pass rate of a Claude-powered wine-pairing recommender dropped on the latest test run. The shop owner reading the report can see the lower number and has no idea what the developer did to cause it.

What's missing is `change.md`. In the claude-api skill's eval setup, each tested version of the app is a variant, and every variant other than `baseline` should hold this file in its directory (`v1`, `v2`, ...). It states what was changed and why. The report uses it as the rationale in the Harness Changes panel; without it, the reader sees that a metric moved and cannot see the cause.

```markdown
Limit suggestions to bottles in stock

Customers were offered wines we no longer carry, so the
system prompt now restricts picks to the current list.
```

The first non-heading line doubles as the variant's one-line description.